While adding Claude to her lab's new Slack channel, a research technician named Amparo pasted an identifier from old notes into the settings. The beta Claude Tag API replied with HTTP 404, and she assumes the channel could not be found.

The error code, `slack_channel_set_up_environment_not_found`, points elsewhere. The value in `settings.environment_id` names no Environment within the organization's reach, and by the time this surfaced the request had already set the channel up. The channel stays set up with every setting unset, including settings that had nothing to do with the Environment. The details give its identifier, which starts with `slch_`:

```json
{
  "error_code": "slack_channel_set_up_environment_not_found",
  "slack_channel_id": "slch_..."
}
```

Amparo finds the right Environment identifier and sends all her settings again, this time to `POST /v1/organizations/claude_tag/slack_channels/{id}` with the `slch_` value as `{id}`.